The last step of an IP allowlist update in the Claude Admin API (beta) is waiting for the change to apply. Additions and removals alike can take up to 15 minutes to reach an organization's traffic, and some connections in Claude Enterprise take longer than that. During the wait, applications should be watched for 403 responses, and any address that was missed should be added to the list.